A QA lead wants the linter to run predictably and a Slack message posted when Claude Code finishes, including at the end of very long sessions.

Hooks are the method for this. Claude Code hooks fire on lifecycle events, and Anthropic's June 18, 2026 article on steering Claude Code recommends them for deterministic automation: running linters, posting to Slack on completion, blocking commands, or backing up chat history on PreCompact.

Hooks bypass compaction entirely, so compacting a long conversation doesn't drop them. Their context cost is low because the configuration lives outside the main context, though some output may return to it, such as blocking errors. The QA lead would set up one hook for the linter and another for the Slack post, instead of writing those requests into CLAUDE.md, where every line costs tokens.